An engineer at a property management firm runs a maintenance agent on Claude Managed Agents from a Java service. The agent uses tools that his team defined itself, and he wants to attach a permission rule to them. Searching his SDK version, he finds no setting for that on those tools.

The setting arrived in version 3.19.0 of the Anthropic Java SDK (`anthropic-sdk-java`), released on 2026-12-09. In that release, Managed Agents gained `permission_policy` on custom tools. The same change added `async_tools` in two places, on sessions and on deployments, as part of the SDK's new support for async tools.

He needs 3.19.0 or later, and he should look for each field on the right object: `permission_policy` sits on the custom tool, while `async_tools` sits on the session or the deployment.